**SSH environment**

SSH, an option in the environment selector of the Claude desktop app's Code tab, connects a Claude Code session to a remote machine such as your own server, a cloud VM, or a dev container. You must add a connection before using it. The first time you connect, Desktop installs Claude Code on the remote machine automatically. A running task can keep going while Desktop is disconnected, but with a Claude account it can stop once its sign-in expires.